**Blank `id` on a `user.interrupt` event: is my client broken?**

*Listing events for a Claude Managed Agents session, one interrupt came back with an empty ID. Serialization bug on my side?*

Probably not. In the current implementation of Managed Agents, interrupt events may have empty IDs. When you troubleshoot, pin the interrupt down another way: read its `processed_at` timestamp and note the IDs of the events around it. Together those tell you where in the session the interrupt landed.

One case leaves you nothing to pin down. If you sent the interrupt while the session was paused at its budget cap (`stop_reason: budget_reached`), the event was never persisted. It is absent from the event list altogether, so neither a timestamp nor neighboring IDs will lead you to it.